A chat user asks something that Claude refuses, then moves on to another topic. If the chat runs on a message thread (beta, header `message-threads-2026-08-12`), the follow-up should not go out as a continue request. Threads are append-only, so the offending turn can't be edited where it is stored. Start over with a new thread whose history leaves that turn out or words it differently. The SDK's thread helper does so without extra code; a hand-written loop has to test each response for `stop_reason: "refusal"`.